A plant that already has a current-revision routing or trustworthy actuals for a part should price from those records and use a CAD model only to cross-check them. For that reason the records are gathered before any model is built. Anthropic's Claude for Manufacturing plugin fixes this order deliberately in its `rfq-to-quote` skill, which carries a request for quote through to a quote: cost history, routings and actuals come in at step 6, and the design step follows as step 7.